# Worked example: following one programmatic tool call through the Claude API

This example traces the JSON blocks exchanged when code written by `claude-opus-5-6` calls a custom `query_database` tool. The feature is programmatic tool calling, in which Claude's code invokes your tools from a code execution container. It needs code execution tool version `code_execution_20260120` or later.

**1. The code asks for data.** The response contains a `tool_use` block with `id`, `name`, `input` and a `caller` object. The `tool_id` inside `caller` points to the code execution that issued the call.

```json
{
  "type": "tool_use",
  "id": "toolu_abc123",
  "name": "query_database",
  "input": { "sql": "<sql>" },
  "caller": {
    "type": "code_execution_20260120",
    "tool_id": "srvtoolu_xyz789"
  }
}
```

**2. Your application answers.** Send a `user` message holding a `tool_result` whose `tool_use_id` repeats the `id` above. The `content` is handed to the paused code.

```json
{
  "role": "user",
  "content": [
    {
      "type": "tool_result",
      "tool_use_id": "toolu_abc123",
      "content": "[{\"customer_id\": \"C1\", \"revenue\": 45000, \"orders\": 23}]"
    }
  ]
}
```

Had the query failed, the same block could carry the failure as text, such as `"Error: Query timeout - table lock exceeded 30 seconds"`. The running code would receive that string and could handle it.

**3. The code finishes.** Once no calls remain unanswered and the script completes, this block arrives:

```json
{
  "type": "code_execution_tool_result",
  "tool_use_id": "srvtoolu_xyz789",
  "content": {
    "type": "code_execution_result",
    "stdout": "Analysis complete. Top 5 customers identified from 847 total records.",
    "stderr": "",
    "return_code": 0,
    "content": []
  }
}
```

Two IDs run through the exchange. `toolu_abc123` links your result to a single tool call, while `srvtoolu_xyz789` links both the `caller` and the completion block to the code execution.